A named profile, in the Claude Platform `ant` CLI, stores one sign-in. The token from an interactive sign-in is scoped to one workspace at most, so each additional workspace gets a profile of its own:

```bash
ant auth login --profile other-ws
ant profile activate default
```

The first command creates `other-ws`. Pick the workspace in the browser, or add `--workspace-id` to skip the picker. That sign-in also makes `other-ws` the active profile, which is why the second command switches back to the day-to-day profile, `default` in this example.